**Q: Where's the version history in Claude Design?**

There isn't one yet; the lack of version history is a known limitation of Claude Design. You can still protect your work before a big change by asking Claude in the chat. Tell it something like "Save what we have and try a completely different approach." Claude saves the current project and confirms where it's saved, which lets you refer back to that earlier iteration in the conversation. For small slips in the editor, such as deleting or duplicating the wrong layer, press Cmd+Z (Ctrl+Z on Windows) to undo.